"AI Fluency for creative work", the Claude Academy course on making intentional decisions about AI in a creative practice, carries a 2025 copyright held by Rick Dakan, Joseph Feller, and Anthropic. The license under which it is released is CC BY-NC-SA 4.0.